Dmitri's game studio has one Python wrapper for all its Claude API calls. Now a few requests need a preview feature, and he is about to duplicate the whole function to handle them.

One line avoids that. In the Anthropic Python SDK, a request that includes `betas` goes through `client.beta.messages`, and other requests go through `client.messages`. The Claude Cookbook's latency optimization notebook, which needs `anthropic` 2.2.0 or later, chooses between them by looking at the request and then streams the same way for both:

```python
api = client.beta.messages if "betas" in request else client.messages
with api.stream(**request) as stream:
    message = stream.get_final_message()
```

A fast mode request on Claude Opus 5.5, which carries `speed="fast"` and `betas=["fast-mode-2026-02-01"]`, takes the beta path. His ordinary requests have no `betas` key and keep using `client.messages`.